Kenji maintains developer tooling at a game studio. The studio's LLM gateway, a proxy between Claude Code and the model provider, wants a second token in a header of its own, and that token expires quickly. His workaround is a shell alias that fetches a new token and re-exports it, which his colleagues keep forgetting to run.

Claude Code has a settings key for this case. To send a short-lived token in an extra header, Kenji sets `customHeadersHelper` to a command that prints the header as JSON.

The choice of key depends on which header carries the value. `customHeadersHelper` is for an extra header. When the value is a credential that belongs in `Authorization` or `x-api-key`, the right key is `apiKeyHelper`, which names a command that Claude Code runs to fetch the gateway credential.